**What roles can I pass when adding a service account to a workspace?**

There are four. On the Claude API's Add Workspace To Service Account endpoint (`POST /v1/organizations/service_accounts/{service_account_id}/workspaces`), the `workspace_role` body parameter has the type `NoBillingWorkspaceRole`, which accepts:

- `"workspace_admin"`
- `"workspace_developer"`
- `"workspace_restricted_developer"`
- `"workspace_user"`

The value you pick becomes the service account's role in the workspace named by `workspace_id`. Note that `"workspace_billing"` is missing from this list, since service accounts cannot hold that role. If the account is already an explicit member of the workspace, the role you send replaces its current one.